To keep any agent from checking its own work, one of Anthropic's life sciences skills assigns every step to a separate sub-agent (a helper agent given one piece of the job). The work moves through five phases, beginning with Registry, continuing through Trial cards, Research and Model, and ending with Report. This arrangement belongs to Clinical Trial Forecast, the Claude Science skill that estimates whether a registered clinical trial will meet its goal.